# What a Claude Code GitHub Action run costs

The Claude Code GitHub Action (`anthropics/claude-code-action`) runs Claude Code inside a repository's GitHub Actions workflows, and every run draws on two separate resources.

The first is GitHub Actions minutes. The action executes on GitHub-hosted runners, so its running time counts against your minutes. The second is API tokens. How many tokens an interaction uses depends on how long the prompts and responses are, how complex the task is, and how large the codebase is.

Authentication decides where the model usage is charged. A workflow that authenticates with an OAuth token uses your Claude subscription instead of API billing. You generate that token with `claude setup-token` and supply it through the `claude_code_oauth_token` input.

Two approaches reduce both kinds of cost.

**Clearer context.** A specific `@claude` request lets Claude finish in fewer turns. Issue templates put the background in front of Claude from the start. `CLAUDE.md`, the file in the repository root that holds project standards, should stay concise because Claude reads it on every run.

**Limits on work.** The `--max-turns` argument limits iterations and goes in `claude_args`, the input that passes CLI arguments to Claude Code. Workflow-level timeouts guard against runaway jobs, and GitHub's concurrency controls limit how many runs happen in parallel.

This step authenticates with a subscription and caps the run at five turns. The secret name is the example's own choice.

```yaml
- uses: anthropics/claude-code-action@v1
  with:
    claude_code_oauth_token: ${{ secrets.CLAUDE_CODE_OAUTH_TOKEN }}
    claude_args: "--max-turns 5"
```